People and service accounts with the ability to act in your organization can be identified from Terraform state, even though organization resources put no secrets there. The details about people depend on the configuration: the beta Anthropic Terraform provider stores each member's name, email, and role when one of two data sources is in use. Those data sources are `anthropic_organization_users` and `anthropic_organization_user`.